**Q: I register MCP servers with Claude Code from my shell, and the JSON I pass includes a token. Can I avoid typing that token as part of the command?**

Yes, as of Claude Code 2.1.327. That release added a form of `claude mcp add-json` that ends in a dash, which tells the command to read the server's JSON from standard input (stdin):

```bash
claude mcp add-json <name> -
```

Put the server's name in place of `<name>` and supply the JSON on stdin, for example through a pipe. Because the JSON is no longer an argument, any token in it can stay off the command line. One limit applies: the stdin form is not available inside a Claude Code session, so run it from outside one.